Aiko's Claude Code plugin worked on her laptop because its hook pointed at a script under her home folder. On a colleague's machine that path didn't exist. She had also been caching results next to the script.

For files shipped with a plugin, the variable `${CLAUDE_PLUGIN_ROOT}` solves the path problem. It resolves to the absolute path of the plugin's installed version and is meant for bundled scripts, binaries, and config files. In a shell-form hook she wraps it in double quotes so a path with spaces stays one word:

```json
{
  "type": "command",
  "command": "\"${CLAUDE_PLUGIN_ROOT}\"/scripts/process.sh"
}
```

The cache needs a different home. The `${CLAUDE_PLUGIN_ROOT}` path changes when the plugin updates, so anything that must last across updates should be written to `${CLAUDE_PLUGIN_DATA}`, a directory Claude Code keeps between versions.